Mid-release, a QA manager asks that nobody's model change until testing ends. Her admin's first idea is to tell every developer by chat which version to select by hand.

Claude apps gateway admins can pin versions centrally instead. Setting `ANTHROPIC_DEFAULT_OPUS_MODEL` and `ANTHROPIC_DEFAULT_SONNET_MODEL` in the developers' managed settings keeps them on specific Opus and Sonnet versions, and the same variables serve for custom model IDs. This example holds developers on Opus 4.7 and Sonnet 4.6:

```json
{
  "env": {
    "ANTHROPIC_DEFAULT_OPUS_MODEL": "claude-opus-4-7",
    "ANTHROPIC_DEFAULT_SONNET_MODEL": "claude-sonnet-4-6"
  }
}
```

The pin matters because, from Claude Code v2.1.352, developers who sign in through `/login` otherwise default to the newest Opus the gateway offers, and the `sonnet` alias uses the newest Sonnet.